# Forum answer: "I raised the budget and fixed the agent in one call, and neither change stuck"

**Question.** My Claude Managed Agents session (beta) is `idle` with `budget_reached`. The agent had started a workflow run over a few hundred invoices. I sent one session update containing a higher `budget` and a revised `agent`, and got a 400. Nothing is running, so why was it refused? And why is the budget unchanged?

**Answer.** The budget paused your run, and a paused run is still open. A session's `agent` can't be updated while any run is open, so that part of the request returns 400 with `error.details.error_code: "workflow_run_open"`. The server rejects such a request whole, which is why `budget` was dropped along with it. In C# and Go, the fields are `Agent` and `Budget`.

Split the work:

1. **Change the budget alone.** Raising or removing it lets the session accept `user.message` again and resumes the runs that the budget paused. If you also interrupted the session and that paused a run, the budget change won't restart it. Send a `user.message` asking the agent to continue.
2. **Let the runs end.** Wait for each one's `workflow_run.status_ended`, or ask the agent to stop its runs.
3. **Update `agent`.**

Doing nothing is a slow alternative. A paused run ends by itself only when its lifetime passes, and that lifetime keeps counting during the pause, so you could end up with `timeout_error` and no resumed work.

**Follow-up.** *Can I edit the underlying agent instead?* That update is accepted while runs are open. It won't alter this session, though, because the session keeps its own copy of the agent.